**I've worked in treasury for years, so the ratios are routine for me. My understanding is that the pyvar-liquidity-risk skill also handles stress scenarios and survival horizon. Is that right?**

That's right. The `pyvar-liquidity-risk` skill comes with the Pyvar Liquidity Risk plugin, and the plugin's Claude marketplace listing names both stress scenarios and survival horizon among the functions that the skill runs. According to the same listing, the skill also runs LCR (liquidity coverage ratio) and NSFR (net stable funding ratio), classification of HQLA (high-quality liquid assets), cash-flow ladders, intraday liquidity and funding concentration. These belong to pyvar's set of 40 liquidity-risk functions, which the skill runs on the live pyvar.com API.